No Owner has to add a certificate authority (CA) in claude.ai, and nobody on your team has to issue or renew a server certificate, when the tunnel stack's setup component does those tasks for a Claude Enterprise MCP tunnel. The component also creates the CA, and the key for that CA is in the deployment. This division of work is the setup token option, which doesn't fit if the CA key must be kept out of the deployment.